Social analytics and market intelligence about companies, brands, stocks, and cryptocurrencies are what one Claude marketplace plugin says it provides, describing its coverage as comprehensive. The data is reached through LunarCrush's AI-data platform, and the plugin carries the same name, LunarCrush. These descriptions are the claims of the plugin's marketplace listing on claude.com.